# Resources, prompts and tools in the Model Context Protocol

An MCP server offers three kinds of capability, and they differ in who uses them. A **resource** is read-only data at a URI, which the client application reads and attaches as context. A **prompt** is a message template that a user invokes by name. A **tool** is anything the model should call, including operations that have side effects.

In the MCP TypeScript SDK v2, `server.registerResource` takes a name, a URI, metadata (`title`, `description`, `mimeType`) and a handler. The handler returns a `contents` array whose entries carry `uri`, `mimeType` and `text`. In this example `apiRequest` is the server's own helper for calling an upstream API:

```typescript
server.registerResource(
  "example-teams",
  "example://teams",
  { title: "Teams", description: "Every team in the Example workspace", mimeType: "application/json" },
  async (uri, ctx) => {
    const teams = await apiRequest<unknown>("teams", {}, ctx.mcpReq.signal);
    return { contents: [{ uri: uri.href, mimeType: "application/json", text: JSON.stringify(teams) }] };
  }
);
```

A family of URIs is described with a `ResourceTemplate` in place of the fixed URI, for instance `new ResourceTemplate("example://users/{userId}", { list: undefined })`. The matched variables then become the handler's second argument, as in `async (uri, { userId }, ctx) => ...`. With `{ list: undefined }` the instances can be read but are not listed; a `list` callback returning `{ resources: [...] }` makes them show up in `resources/list`.

Prompts are registered with `server.registerPrompt`, whose options are `title`, `description` and an `argsSchema` built with `z.object({...})`. The handler returns `{ messages: [{ role: "user", content: { type: "text", text } }] }`. An argument wrapped in `completable()` can be autocompleted by clients while the user types.